Claude Models on Google Cloud (Anthropic managed) has two prerequisites for everyone: a Google Cloud project and an installed gcloud CLI. Two more depend on how you plan to use it. Calling Claude from Python needs Python 3.10 or later, and using Claude Code needs version 2.1.307 or later. The first command below shows your Claude Code version, and the second updates it.

```bash
claude --version
claude update
```